A regulatory affairs associate at a drug company spends much of her day working in Claude and wishes she could reach a curated body of global regulatory material on drug products without switching to another application. The Claude marketplace on claude.com has a plugin listing that addresses this: Cortellis CMC Intelligence. It is an MCP connector, a link between Claude and an outside service, and it is powered by Clarivate's product of the same name, Cortellis CMC Intelligence. The connector links Claude to Clarivate's global regulatory CMC content, which the listing describes as trusted and human-curated. To use it, she opens the Cortellis CMC Intelligence page in the Claude marketplace and selects "Add to Claude."